A hobbyist wrote a Claude Code plugin that trims text as it enters the conversation. At his new job it shortens tool results but leaves reminders and summaries alone.

His employer's setup seats the sec-default mod, which at `session.append` keeps certain rows as made by sending them past the user tier, where his plugin runs. Those rows are the ones the engine injects for the model (the `attachment` and `hook-context` doors), a compaction's rows (the `compaction` door), a skill's body handed over by the Skill tool (the `tool-message` door, that tool's rows alone), and notes appended by an organization's plugin. All other rows pass as the chain leaves them: prompts, responses, tool results, notes from a person's plugin, and notes the engine itself makes, a Stop hook's feedback among them.